**Test plan: customer-handling logic for an Enterprise Frontier Safeguards platform**

Each case below gives an input and the behavior expected from a platform that serves customers with Enterprise Frontier Safeguards (EFS).

**Status events (organization webhooks, Claude Platform only)**

1. A `user_profile.program_status_updated` event arrives. The handler retrieves the user profile named by `data.user_profile_id` and decides from its `programs.efs`. The event only says the status might have changed, and the profile can be newer than the event.
2. That retrieval returns 404. The handler records the user profile as deleted.

**Profile values**

3. `programs.efs` is `null` (`None` in Python) and the platform removed the eligibility mark: no alert, since this is expected.
4. The same empty value with the mark untouched: start the "A customer has no status" procedure.
5. A relied-on feature is `inactive` with the mark untouched: raise it with the Anthropic account team. If the customer gets zero data retention (ZDR) instead of EFS, apply the rules for stopping ZDR.

**Access Transparency records**

These arrive in the platform's Compliance API Activity Feed, not directly at customers. This Python helper is the unit under test, where `message_log` maps message IDs to customers' user profile IDs:

```python
def owner(record, message_log):
    if record.get("user_profile_id"):
        return record["user_profile_id"]
    message_id = (record.get("resource_details") or {}).get("id")
    return message_log.get(message_id) if message_id else None
```

6. With `user_profile_id` present, that value identifies the customer.
7. With only `resource_details.id`, a message ID, the log supplies the customer.
8. With neither field, the result is `None`, because such a record names no customer.

**Safety Case display**

9. A Safety Case names one customer's user profile yet lists another customer's messages, which can happen. The view shown to the customer holds only messages sent with their own user profile.